**Why stored embeddings have length 1.0**

An embedding that starts as [0.30, 0.97] is stored as [0.295, 0.955] in Claude Academy's RAG (retrieval-augmented generation) example, and one that starts as [0.97, 0.34] is stored as [0.944, 0.331]. The values changed because every vector was scaled until its magnitude equaled 1.0, which places these two-number vectors precisely on the edge of a unit circle. This scaling occurs before storage and is usually done for you by the embedding API. Its name is normalization.